**Triage speed of Anthropic's on-call Claude**

Anthropic's on-call Claude, built on Claude Tag, posted its first evidence-grounded analysis a median of 14 minutes after a CI incident opened. In the fastest cases its first report named the root cause within 4 minutes. Both figures come from Sachin Malhotra, an engineer on the Continuous Integration team, in his August 18, 2026 article, where he says the real savings come from investigation more than from filtering alert noise.